# Worked example: following a header and provoking errors in the MCP Inspector

A developer wants to see header mirroring and error handling on a modern-era (2026-07-28) MCP connection. With the Inspector repository cloned and its test servers built, she starts one from the repo root:

```bash
node test-servers/build/server-composable.js --config test-servers/configs/xmcpheader-modern-http.json
```

She sets **Protocol Era** to `modern` in the web client's **Server Settings**, connects, and opens `get_weather` in the **Tools** tab. Its detail panel has a "Mirrored request headers (SEP-2243)" section reading `city -> Mcp-Param-City`. The section appears because the `city` argument has a valid `x-mcp-header` annotation, the SEP-2243 way of asking a Streamable HTTP client to mirror an argument's value into an `Mcp-Param-*` header.

She runs the tool with `Boston`, and the Network sidebar confirms `mcp-param-city: Boston`. The browser did not send that header. The Inspector's Node backend added it while issuing the upstream request. On a modern connection the Inspector performs this mirroring itself in all three of its clients.

Next she provokes the two `-32602` panels. Calling `trigger_invalid_params` on this server yields "Invalid Parameters". Calling a name that is absent from the server's `tools/list` yields "Unknown Tool".

For errors that pair a real HTTP status with a JSON-RPC error body, she switches servers:

```bash
node test-servers/build/server-composable.js --config test-servers/configs/modern-network-http.json
```

This server has four tools, one per error class. `trigger_header_mismatch` returns `-32020`, `trigger_missing_capability` returns `-32021`, and `trigger_unsupported_version` returns `-32022`, each with HTTP `400`. The fourth, `trigger_method_not_found`, returns `-32601` with HTTP `404`.